**Need this week's rates for two different Claude models?**

Comparing the token rates of Claude Haiku 5.5 and Claude Opus 5.5, or of any other pair, takes a single lookup, because one Claude Platform page carries up-to-date per-token prices for the whole lineup. Checking per model matters: even the price of a cache read differs from one model to another. The page to open is Pricing (platform.claude.com/docs/en/about-claude/pricing).